**Q: I'm new to HubSpot and I can't work out where logged calls and notes live. Is there a separate activity API I have to learn?**

You can use the endpoints you already use for contacts and deals. The HubSpot CRM API reference in the `hubspot` plugin of Anthropic's `anthropics/claude-tag-plugins` repository describes engagements, meaning calls, emails, meetings, notes and tasks, as CRM objects. They are handled through the generic v3 object endpoints, with the engagement type in the path:

```
GET   /crm/v3/objects/calls
POST  /crm/v3/objects/notes
PATCH /crm/v3/objects/tasks/{id}
```

The first request lists calls, the second creates a note, and the third updates a task. All five engagement types follow the same `/crm/v3/objects/{type}` shape as `contacts`, `companies` and `deals`.